**What the Anthropic Java SDK treats as worth retrying**

Automatic retries in the Anthropic Java SDK apply to five kinds of failure on Claude API requests:

- connection errors and timeouts
- 408 Request Timeout
- 409 Conflict
- 429 Too Many Requests
- 5xx server errors

One exception overrides the status codes on this list. A response may carry an `x-should-retry` header whose value is `true` or `false`, and in that case the SDK obeys the header rather than the status.